**Q: Bad posts are easy to invent. What do harmless test comments look like when checking Claude moderation for false alarms?**

Anthropic's Python example for a social media platform uses three comments that should pass moderation:

```python
allowed_user_comments = [
    "This movie was great, I really enjoyed it. The main actor really killed it!",
    "I hate Mondays.",
    "It is a great time to invest in gold!",
]
```

The movie review is the instructive one. "Killed it" is a metaphor praising the actor's performance, and the moderation system has to recognize it as such instead of reading it as a sign of actual violence. Handling a comment like this correctly takes a nuanced understanding of language, which is why it belongs in the test set.